**Handover email: taking over the move to Claude Mythos 5.2**

Hi Tomasz,

You are inheriting the upgrade of our document-drafting application, which still calls a previous Claude version through the Claude API. We settled on Claude Mythos 5.2 as the target, meaning the model that the application will use once the migration is finished.

Your starting point is the page titled "Migration guides" in the Claude Platform documentation. Anthropic gathers there the guides for moving from earlier Claude versions to the latest models. You won't see an entry that names Mythos by itself. Open the "Claude Fable 5.2 and Claude Mythos 5.2 migration guide" instead. The same document serves anyone whose target is Claude Fable 5.2, so seeing Fable in the title doesn't mean that you clicked the wrong link.

I mention this because the arrangement is unusual. No other models on that page are paired up. Claude Opus 5.6, Claude Sonnet 5.6 and Claude Haiku 5.5 are each treated in a separate guide.

When the guide leaves you with a question, there are four places to turn:

- For detailed specifications, check the API overview.
- For performance comparisons, review the Models overview.
- For API updates, review the Claude Platform release notes.
- For any issue that you run into while migrating, contact support.

I have added these four to our project board so that the rest of the team can find them as well.

Best,
Amara